# How to Fetch a Managed Agent on Google Cloud (Anthropic Managed)

These steps retrieve one agent with the beta Get Agent endpoint for Managed Agents when you work on Google Cloud (Anthropic managed).

1. **Find the agent's ID.** The `agent_id` path parameter is a string that identifies the agent uniquely, in the style of `agent_011CZkYpogX7uDKUyvBTophP`. Store it in `AGENT_ID`.
2. **Set the project and workspace.** Put your values in `ANTHROPIC_GOOGLE_CLOUD_PROJECT` and `ANTHROPIC_GOOGLE_CLOUD_WORKSPACE_ID`. On this platform the workspace ID is a segment of the URL path.
3. **Send the request.** The bearer token comes from `gcloud auth application-default print-access-token`.

```bash
curl https://claude.googleapis.com/v1/projects/$ANTHROPIC_GOOGLE_CLOUD_PROJECT/locations/global/workspaces/$ANTHROPIC_GOOGLE_CLOUD_WORKSPACE_ID/invoke/v1/agents/$AGENT_ID \
    -H 'anthropic-version: 2026-10-21' \
    -H 'anthropic-beta: managed-agents-2026-04-01' \
    -H "Authorization: Bearer $(gcloud auth application-default print-access-token)"
```

4. **Decide whether you need a specific version.** As written, the call returns the agent's most recent version. To select another, add the optional `version` query parameter, an int32 number no lower than 1. For example, end the URL with `?version=1` and wrap the URL in double quotes for the shell.
5. **Read the result.** The example 200 response identifies the agent with `id`, `type`, `name`, `description`, `version` and `metadata`. It records `created_at`, `updated_at` and `archived_at`. It also holds `model`, `system`, `skills`, `tools`, `mcp_servers`, `multiagent` and `execution_identity`. In that example both `archived_at` and `multiagent` are `null`, while `execution_identity` is `{"type": "service_account"}`. The numeric `version` field shows which version you received.